Writing unit tests for a sailing-charter company's admin tool, a developer needs a realistic mock of the error that appears when a workspace still has conversations in it. The tool deletes classic projects, which bundle chats, through the Compliance API on Claude Enterprise.

Delete project answers with HTTP 409 in that case, and the body looks like this:

```json
{
  "error": {
    "type": "invalid_request_error",
    "message": "The \"claude_proj_01KGp4eZNug9ri4kE35RSppq\" project cannot be deleted as it has chats attached to it. Delete or detach all chats, and try deleting the project again."
  }
}
```

The error `type` is `invalid_request_error`, and the message quotes the project's ID, so the text varies per project. The tested code path should delete the attached chats or have them moved out in claude.ai, then retry. For a project in the new projects experience, a 409 has another cause: sessions that block the delete.